Reactive or opportunistic content needs room in a campaign schedule, so not every slot in the content calendar should be assigned in advance. The recommended share to keep open is 20%. That figure belongs to the "Build in flexibility" step, which closes the six-step calendar process in campaign-plan, the campaign brief skill of Anthropic's marketing plugin.